A Terraform module author is writing logic that handles each row of a spending-cap report differently depending on what the row's scope is. She needs the full list of cases so that none is missed.

The `anthropic_beta_effective_spend_limits` data source in the Anthropic Terraform provider (public beta) gives `items.scope` seven nested, read-only attributes: `organization`, `organization_service`, `rbac_group`, `seat_tier`, `usage_tier`, `user` and `workspace`.

Five of them hold one string each. `organization_service` has `service`, `rbac_group` has `rbac_group_id` and `seat_tier` has `seat_tier`. `user` has `user_id`, the tagged ID of the member the spend limit applies to, and `workspace` has `workspace_id`, the tagged ID of the workspace it applies to. The remaining two, `organization` and `usage_tier`, list no attributes of their own.